Noor, a QA lead, expected to see an approval question when one of her Claude Code agents needed to run a tool during a test sweep. None arrived, and she found this message instead:

```text
The permission request could not be delivered to the team lead (mailbox write failed)
```

Her agents form an agent team, where a teammate sends its permission request to the lead through the lead's mailbox file under `~/.claude/teams/{team-name}/inboxes/`. The message means that write failed. The teammate's request never reached the lead, so nobody approved the tool call.

Noor should have the teammate try again, because contention for the inbox lock is transient and clears on retry. She can also check free disk space and confirm that her user can write to `~/.claude/teams` and the files under it.